**Worked Example: Rewriting Two Weak Prompts**

Anthropic's article "Best practices for prompt engineering for 2026" repairs two weak instructions in different ways. The first lacks explicit direction, and the second lacks a reason.

**Rewrite 1: say what you want to see**

Vague: "Create an analytics dashboard"

Explicit: "Create an analytics dashboard. Include as many relevant features and interactions as possible. Go beyond the basics to create a fully-featured implementation."

The added sentences ask for comprehensive features and signal that the model should go beyond the minimum. Anthropic's principle is to tell the model exactly what you want to see instead of assuming that it will infer it. The rewrite also matches the article's four practices for explicit prompts. It leads with a direct action verb (the article lists "Write," "Analyze," "Generate" and "Create"), has no preamble, states what the output should include rather than just what to work on, and is specific about quality and depth.

**Rewrite 2: say why it matters**

Less effective: "NEVER use bullet points"

More effective: "I prefer responses in natural paragraph form rather than bullet points because I find flowing prose easier to read and more conversational. Bullet points feel too formal and list-like for my casual learning style."

According to Anthropic, knowing the reasoning behind a rule lets the model make better decisions about related formatting choices. The article says explanation yields more targeted responses and is particularly effective with newer models that can reason about underlying objectives, a claim it ties to no single version.

It recommends supplying context of this kind in four situations: explaining the output's purpose or audience, clarifying why constraints exist, describing how the output will be used, and indicating what problem is being solved.